**Clearing both token lists on an archived tunnel**

Every token still listed on an archived Claude Enterprise MCP tunnel has to be revoked by an Owner, unless the tunnel's banner read "This is a beta tunnel," in which case the step is skipped. A revoke that doesn't succeed gets reported to the engineer running the tunnel stack. To reach the archived tunnel, switch **Status** to **All** on the **Tunnels** page and open it. The two lists to work through are **Setup tokens** and **Connect tokens**.